**The `write:members` scope and Sign Out User**

`write:members` is the scope that an API key must have, in a Claude Enterprise organization, to call the Claude API's Sign Out User endpoint. That endpoint, `POST /v1/organizations/users/{user_id}/sign_out`, signs a member out of Claude everywhere and is in beta. A key lacking the scope receives `403`. The scope does not replace the beta header: requests still need `anthropic-beta: admin-user-sign-out-2026-10-08`.